**Trying a model for one Claude Code session**

To use a particular Claude model for a single terminal session of Claude Code, name it at launch. Start from a fresh terminal session and pass the model's ID after the `--model` flag. Haiku 4.5 needs its dated ID, while the ID for Opus 5.5 carries no date. The choice is a one-time change that covers that session alone.

```bash
# Haiku 4.5
claude --model claude-haiku-4-5-20251001

# Opus 5.5
claude --model claude-opus-5-5
```